**Reply to a procurement colleague about Claude on Bedrock**

Hi Dana,

Here are answers to your four questions about Claude in Amazon Bedrock, which we reach through the `bedrock-mantle` endpoint.

You asked why two prices appear for one model. Amazon Bedrock has two endpoint types. A global endpoint routes dynamically across all available regions for maximum availability, and it carries no premium. A regional endpoint resolves to the single AWS region we name, exists for data-residency requirements, and costs 10 percent more than global. Usage priced at $4,000 on global would come to $4,400 on regional.

You asked which models can use the endpoint without the premium. There are ten: Claude Fable 5.1 and Claude Fable 5; Claude Opus 5.5, Claude Opus 5, Claude Opus 4.8, and Claude Opus 4.7; Claude Sonnet 5.5 and Claude Sonnet 5; Claude Haiku 5.5 and Claude Haiku 4.5. Amazon Bedrock sets access criteria per model, which is a separate check.

You asked how far we can grow. We start at 2 million input tokens per minute. We can ask for as much as 5 million input and 500,000 output tokens per minute with no additional Anthropic approval. Limits on requests per minute are enforced by AWS, and changing them means contacting AWS Support.

You asked which vendor to list as the contact. List AWS. Amazon Bedrock governs data handling, described in AWS's "Data protection in Amazon Bedrock". Help comes from AWS Support or our AWS account team, and they should receive our AWS account ID plus the `request-id` of any failed API response.

Regards,
Sam